Renaming a module across a Ruby project, pulling code out into its own variable or method, and applying a quick fix are handled in Claude Code by rename symbol, the extract-to-variable and extract-to-method refactorings, and code actions. Locating code is handled by find references and by a symbol search that covers the whole workspace. These navigation and refactoring capabilities come from the Claude marketplace plugin named Ruby LSP.